In the Slack channel of a small architecture studio, the real debates happen in replies. Someone posts "facade material?" and thirty answers pile up underneath. Tomás, a project architect, worried that an automated recap would list the question and miss everything said below it.

The `summarize-channel` command in the partner-built Slack plugin, found in Anthropic's GitHub repository anthropics/knowledge-work-plugins, addresses this in its third step. After Claude reads the channel's recent messages, it is told to use the `slack_read_thread` tool on any message that has a thread with replies and read the thread's contents. The stated reason is "so the summary captures threaded discussions." For Tomás, that means the replies under the facade question are read along with the top-level posts. The finished summary is also meant to cover active threads and their conclusions, if there are any.